A bare `user.interrupt`, meaning one with no `session_thread_id`, is not a primary-only stop in Claude Managed Agents (beta). In a multiagent session it interrupts the non-archived subagent threads as well as the primary thread. Naming the primary thread is not always narrower, either. When dynamic workflows are on, an interrupt whose `session_thread_id` is the primary thread affects open workflow runs and their threads in the same way as an interrupt that omits the field.